Ingrid, a museum's development director, will review donation figures on a laptop, glance at them on a smaller screen, and print a copy for the board. She asks what the finished page will be made of and how it will look. The `/build-dashboard` skill in the `data` plugin of Anthropic's anthropics/knowledge-work-plugins repository produces a single HTML file in semantic HTML5, with a responsive grid built on CSS Grid or Flexbox that works on different screen sizes. It contains filter controls (dropdowns, date pickers, toggles), KPI cards showing headline values with labels, chart containers, and a data table with sortable headers. The styling is card-based with subtle shadows, in clean whites and grays with accent colors for data. System fonts are used for fast loading, and print-friendly styles are included for Ingrid's board copy.